**Q: Deepgram's JSON is huge. Where's just the text, so I can send it to Claude?**

The Claude Cookbook's Deepgram notebook, published April 10, 2024, finds the plain transcript at `data["results"]["channels"][0]["alternatives"][0]["transcript"]`, where `data` is the saved Deepgram output loaded with `json.load`. Its Python helper looks like this:

```python
import json

def get_transcript(transcription_file):
    with open(transcription_file) as file:
        data = json.load(file)
        result = data["results"]["channels"][0]["alternatives"][0]["transcript"]
        return result

message_text = get_transcript("transcript.json")
```

The path goes into `results`, takes the first item of `channels`, takes the first item of `alternatives`, and reads its `transcript` field. The notebook uses this same path twice: once to print the transcript for you to read, and once to produce the text that it sends to Claude when asking for interview questions.